**Prerequisite imports for spatial analysis in the scvi-tools skill**

`scvi`, `scanpy`, `squidpy` and `numpy` are the four Python libraries that the scvi-tools skill in Anthropic's bio-research plugin lists as prerequisites for its spatial transcriptomics workflows, which cover DestVI deconvolution and resolVI spatial modeling. Three of them are imported under short aliases: `sc`, `sq` and `np`. The setup block ends by printing the installed scvi-tools version.

```python
import scvi
import scanpy as sc
import squidpy as sq
import numpy as np

print(f"scvi-tools version: {scvi.__version__}")
```